**We maintain the same Claude agent in Python and TypeScript. Both bump `max_tokens` inside the tool runner loop, but only the TypeScript one loses turns. Why?**

The two similarly named methods of the beta tool runner have different side effects. Python's `set_messages_params()` changes request parameters without taking over message history, so the runner goes on appending the assistant message and tool result:

```python
for message in runner:
    runner.set_messages_params(lambda params: {**params, "max_tokens": 2048})
```

TypeScript's `setMessagesParams()` marks the runner's state as modified. The assistant message and tool result of that iteration are dropped, and the next request is sent with your state. A line-by-line port from Python therefore discards every turn in which the call is made.